A moving company runs a separate Slack workspace for each depot. Its developer is building a lookup table for a later channel-setup job. She has started writing a paging loop and is unsure which of two IDs per workspace to keep.

In the Claude Tag API, the Claude Enterprise beta for managing Claude as a Slack teammate, listing workspaces returns `{"data": [...], "next_page": ...}`. Her loop is unnecessary with the Python SDK, because iterating over the result fetches more pages as needed.

```python
import anthropic

client = anthropic.Anthropic()

workspaces = client.beta.organization.claude_tag.slack_workspaces.list()
slack_ids = [workspace.slack.workspace_id for workspace in workspaces]
```

Channel setup needs `slack.workspace_id`, which is Slack's own ID and looks like `T01ABCD2EFG`. The top-level `id`, such as `slws_011CZkZnWa7xPc3uJfZe5LgT`, is the API's ID for the workspace and is not the value to copy for setup.